Tomás tested his company's new AI proxy from a terminal and every call succeeded. From the Claude add-in in Excel, nothing comes back.

The difference is where the call starts. The Claude Office add-in calls a gateway set with `azure_base_url` (Microsoft Foundry) or `gcp_base_url` (Vertex AI) from the browser, so three conditions apply:

1. The gateway URL must use HTTPS.
2. The gateway must meet the add-in's CORS requirements, the browser's rules for cross-origin requests. The taskpane loads from `https://pivot.claude.ai`, and the browser silently discards responses that lack CORS headers.
3. The organization's network must allow the gateway's domain.

For the second condition, Tomás makes the gateway return this header (or `*` as its value) on every response, including GET, POST, OPTIONS and errors, since setting it only on the preflight is insufficient:

```
Access-Control-Allow-Origin: https://pivot.claude.ai
```